Whether a Claude migration hurts the bill or the answers hints at which kind of leftover prompt text to look for. Higher spend points toward instructions the newer model over-obeys. Lost accuracy points toward text that has stopped fitting the model. For the accuracy side, Anthropic's support-desk evaluation found that Claude Opus 5 recovered when any of these was deleted: a homemade scratchpad that competes with the model's own thinking, contradictory rules, or a thinking setting that has been retired. Both kinds are stale prompt text, the target of a prompt audit.